Whether Anthropic has confirmed who is behind a plugin shows up in the Claude marketplace as a developer tier. A plugin marked Verified comes from a developer whose identity Anthropic has checked and verified. One plugin with that tier is a free, open-source tool for Google Ads and Google Analytics analysis, published by FlaiData under the name Flai Google.